**Q: I'm new to Claude Code cloud sessions and honestly can't tell whether the GitHub side is set up properly. Where do I check?**

Go to Settings › Connectors › GitHub. Claude Code 2.1.282 (September 24, 2026) added Claude GitHub App status to that page for cloud sessions. The status shows two things for your account: whether the Claude GitHub App is installed, and whether it is reachable. The page also includes steps to connect, install or reconnect, so you can follow whichever one matches the state you see. If a cloud session has trouble with a GitHub repository, that page tells you whether the app itself is in place.